**Q: Vault env var credentials + self-hosted worker. Possible?**

Not in Claude Managed Agents (beta). Environment variable credentials in vaults are available to cloud environments, where each session gets a fresh Linux container on Anthropic-managed infrastructure. With a self-hosted sandbox, your own worker program executes the agent's bash and file tool calls on your machines, and this vault feature is one of the things you give up. Don't confuse these credentials with the ones your application itself uses (an API key, AWS credentials, or Google Cloud credentials), which do carry over to a self-hosted setup. An agent that relies on environment variable credentials from a vault should be flagged before any migration, because they stop working after the switch.